**Room to reason on multi-step tasks**

Debugging a failure, analyzing a problem, and running an agent all involve several steps, and tasks of this kind benefit most when the model can reason first and reply afterward. On Claude Platform, the feature that provides this is called thinking. It acts like scratch paper for models that support it, Claude Opus 5.6 among them. The scratch work stays separate from the final answer, and Claude itself sizes it to each request.